**Claude Sonnet 5.5 to Claude Sonnet 5.6: the three added steps**

Migrating from Claude Sonnet 5.5 to Claude Sonnet 5.6 takes the steps that every starting model shares, plus three more:

- Swap out any advisor that Claude Sonnet 5.6 rejects, and expect the advice to arrive encrypted.
- Keep batch requests within 128,000 output tokens.
- On the Claude API, move heavy traffic over gradually.

One caution covers the whole list. Whenever a step alters the system prompt or the tools, roll it out in new conversations and not in ones already underway.